**Our experimental MCP extension has been solid for ages, honestly. Can we jump it straight to Stable?**

Not on your own authority. SEP-3392 (created 2026-09-25) states that a Model Context Protocol extension MUST NOT skip Beta, and it allows one exception: the Core Maintainers can waive the requirement by a recorded vote. An Extension Maintainer's approval does not substitute for that vote.

Without a waiver, the route runs in order. An Extensions Track SEP moves the extension from Experimental to Beta, and a second Extensions Track SEP moves it from Beta to Stable. Promotion into the core specification, through a Standards Track SEP, likewise starts from Beta or Stable.